**Matching each tracing task to its fully qualified Anthropic Java class**

Each OpenTelemetry setting in the Anthropic Java SDK needs a particular import. Client-level options, such as the tracer provider, use `com.anthropic.core.opentelemetry.OpenTelemetryOptions`. Choosing a content mode uses `com.anthropic.core.opentelemetry.OpenTelemetryContentMode`. A conversation ID on a single call needs two imports, `com.anthropic.core.opentelemetry.OpenTelemetryRequestOptions` and `com.anthropic.core.RequestOptions`. The last of these sits directly in `com.anthropic.core`, while the other three share the `com.anthropic.core.opentelemetry` package.